**3rd-party platform** is a choice at the Claude Code login prompt that launches an interactive setup wizard. It can be used to set up Claude Code with Amazon Bedrock or with Google Vertex AI. To reach it, start Claude Code:

```bash
claude
```

At the login prompt, select **3rd-party platform**, and the wizard begins.